A tool at a print shop takes several minutes to lay out and queue a large catalog job. Account managers will trigger it from claude.ai, and the developer asks herself what happens if the connection drops midway and someone runs the tool again.

Her server is a private Model Context Protocol (MCP) server, reached through an MCP tunnel in Claude Enterprise as a custom connector. Calls through the tunnel can be interrupted, and the tunnel's limits for MCP servers cover such calls. The recommended practice is to make long-running tools safe to repeat.

For the print shop, that means a second call for the same order must not queue a second print run. One design in her own code has the tool take the order number, look for a job already started under it, and report on that job.